**Can I match hook calls to my OpenTelemetry events?**

We export telemetry and also log from TypeScript Agent SDK hooks, and I'd love a shared key so I can join the two by prompt.

Use `prompt_id`. It is a field of `BaseHookInput`, the type that all hook inputs extend, and it holds a UUID for the user prompt that is currently being processed. The value matches the `prompt.id` attribute on OpenTelemetry events, which makes it the join key you're after.

Two conditions apply. The field is absent until the first user input, so a hook that runs earlier has no `prompt_id` to log. It also requires Claude Code v2.1.196 or later. In the type it is declared optional, as `prompt_id?: string`.